**Q: We run on QuickBooks and Shopify, but my business partner says Claude for Small Business is useless unless you hook up all your accounts. True?**

Not true. The Claude for Small Business plugin works with 37 partner connectors, and both of your tools are among them. The list includes Intuit QuickBooks, PayPal, HubSpot, Shopify, Salesforce, Gusto, Square, Stripe, Xero, Canva, Docusign, Google Workspace, Microsoft 365, Slack, and Zapier. An owner who has no connectors at all can upload a spreadsheet or statement instead, and most workflows still run that way.